Protecting data is the goal when the data processing agreement (DPA) under review is a vendor DPA, while defending operational flexibility is the goal when it is a customer DPA. These two aims, one for each direction, are how Anthropic's claude-for-legal GitHub repository describes DPA review in its Privacy Counsel Plugin (`privacy-legal`). The skill that pursues them both is `dpa-review`.